A parts distributor's pricing service expects two things on each call: a key in a custom header and a separate token in `Authorization`. The developer stored only the key with Claude Tag and had Claude send the token itself. The service's logs show the key arriving and the token absent.

Claude Tag does this on purpose. The Claude Tag API (beta, Claude Enterprise organizations only) manages four types of Bundle credential: `bearer`, `basic`, `gcp_service_account_key` and `oauth2_jwt_bearer`. Whenever a request from Claude matches one of them, Claude Tag strips any `Authorization` header that Claude supplied. The removal happens even when the credential sets some other header.

A `bearer` credential accepts a list of headers, so the developer adds a second entry named `Authorization` with the token's full value, next to the custom key header.